Polling is unnecessary for keeping track of whether a cron-driven agent is paused, running again or shut down for good. In Claude Managed Agents (beta), such an agent is run by a scheduled deployment, and every pause, unpause and archive of that deployment is announced by a webhook event. A status dashboard, for instance, can update itself when the notification comes in. In the list of supported webhook event types, these appear under **Deployment events**.